**The `description` field in the customer service agent's tools**

The `description` of each tool in the Claude Cookbook customer service agent recipe (April 3, 2024; Python on the Claude API) carries two pieces of information: the action the tool performs and the output it gives back. For `get_customer_info`, the tool that looks up a customer, the first sentence covers the action and the second covers the return value:

```python
"description": "Retrieves customer information based on their customer ID. Returns the customer's name, email, and phone number.",
```